**Old one-off notes piling up in the history**

A running-coach app slips Claude an occasional note such as "the user just finished a race, so congratulate them first." The note matters for one reply only. To stop it from lingering, the developer wrote cleanup code that deletes such notes from the stored conversation afterward.

Claude Platform offers a turn-scoped system message for this case. It is a kind of mid-conversation system message, which is a system instruction added partway through a conversation rather than in the top-level system prompt. The turn-scoped variety applies only until the next user message.

After that, it stays in the history, but it renders nothing and costs no input tokens. The coach app can send the congratulation note as a turn-scoped system message and leave it where it is: once the runner writes again, the note no longer applies, and the cleanup code is unnecessary.